An IT administrator manages his company's Anthropic organization with the Anthropic Terraform provider. One morning a run ends with an error he believes is a defect. He also has a separate how-to question, and he is unsure where each belongs.

The defect goes in a GitHub issue on anthropics/terraform-provider-anthropic. The project's CONTRIBUTING.md asks that a bug report include five things: steps to reproduce, expected behavior, actual behavior, environment details, and relevant logs or error messages. He writes down the commands he ran, what he thought would happen, what happened instead, and what his setup is, and he pastes in the error text.

His question takes another route. Questions about the provider go in a discussion on GitHub, so he opens one there.